Velocity for Shopify, a plugin in the Claude marketplace, can look up commissions in three ways: by rep, by order or by date range. The commissions are those in Velocity, a Shopify app for B2B brands selling through sales reps, which its listing says calculates commission on every order.